Picture an agent that built a DCF model in .xlsx, went through its revisions against a rubric, and then stopped working. Its transcript is still stored afterward, and it remains so until the developer chooses to delete it. Claude Platform behaves this way because the work ran inside a Claude Managed Agents (beta) session, and a session is a stateful resource. Running an outcome, a target result paired with a grading rubric, does not change that rule.